When a project wraps up and its Claude Enterprise group has no further use, a successful Admin API deletion answers with this body:

```json
{
  "id": "rbac_group_01UvWxYzAbCdEfGhIjKlMn",
  "type": "rbac_group_deleted"
}
```

From then on, the people who were in the group have neither its roles' permissions nor its spend limit, if it had one. Groups owned by an identity provider (`source_type: "scim"`) return 400 instead. The Python SDK call, which maps to `DELETE /v1/organizations/rbac_groups/{rbac_group_id}` and needs a `write:rbac_groups` key, is:

```python
client = anthropic.Anthropic()

client.beta.organization.rbac_groups.delete("rbac_group_01UvWxYzAbCdEfGhIjKlMn")
```